**My agent emitted `agent.custom_tool_use`. Can I just run the tool and reply?**

Not before you look at the event's `evaluated_permission`. In a Claude Managed Agents session, a custom tool is one that your own application executes, and the `agent.custom_tool_use` event is the agent's call to it. The permission value on that event changes what your code should do:

- `ask`: confirm the call first, and run the tool only after that confirmation.
- `deny`: do not run the tool, and do not answer the call with a result either.

A handler that executes every custom tool call it sees would run denied calls and skip confirmations. In the Go SDK, put this check ahead of both the tool execution and the `client.Beta.Sessions.Events.Send` call that returns the result.